A bookkeeper at a small accounting firm keeps copying figures out of a local tool and pasting them into a chat window so an AI assistant can work with them. She wonders whether there is a standard way for the assistant to reach that tool and its data directly.

The Model Context Protocol (MCP) exists for this kind of connection. It is an open protocol that lets applications built on large language models (LLMs) integrate with external data sources and tools. On her own computer, that connection is made through a local MCP server. In Claude Desktop, such servers can be installed as desktop extensions, which are single-click packages. She opens Settings > Extensions, clicks "Browse extensions", and checks whether the directory offers one for her tool.